Writing a chosen prompt into the box and offering the best candidate before any choice is made are separate operations. The first happens on a press of one of the suggestion buttons and uses `$.prompt.fill`. The second applies to the top-ranked suggestion alone, which is passed to `$.prompt.suggest`. These two calls are how next-steps, the prompt-suggestion plugin in anthropics/claude-plugins-community, gets its text to the prompt box.